While writing a thin HTTP wrapper for key maintenance, a backend engineer at a tutoring startup has to decide whether his function must always attach a version header when it modifies a Claude API key, and which value to use as a default.

For the Claude API's Update API Key endpoint, `POST /v1/organizations/api_keys/{api_key_id}`, the header in question is `anthropic-version`. It is listed as an optional string, so his wrapper can treat it as an optional argument. Anthropic's example call does send it, with the value `2026-10-21`, and he can copy that value as his default:

```bash
curl https://api.anthropic.com/v1/organizations/api_keys/$API_KEY_ID \
    -H 'Content-Type: application/json' \
    -H 'anthropic-version: 2026-10-21' \
    -H "Authorization: Bearer $ANTHROPIC_API_KEY" \
    -d '{}'
```

The header goes alongside `Content-Type` and `Authorization`, separate from the JSON body that carries `name` and `status`.